**Q: Our summarizer sets an "incomplete" flag only when Claude hits `max_tokens`. Are we missing cases?**

Yes, two. The Claude Messages API has two more `stop_reason` values that call for treating the output as truncated.

`model_context_window_exceeded` means the response filled the model's context window.

`server_timeout`, a beta value, means the API ended a request at or before its server timeout. It applies to requests with Resumable Messages enabled, the beta feature that lets one turn span several requests. After this stop, check `stop_details.resumption`: if it has the type `available`, resume the turn.

When a request enables Resumable Messages, handle `model_context_window_exceeded` and `max_tokens` with the Resumable Messages steps instead of the standard ones.